Priya wrote a set of instructions that teaches her AI agent to draft grant reports, packaged as an Agent Skill (a directory with a `SKILL.md` file). She typed one request, liked the result, and was about to share the skill with her nonprofit's staff. A single good answer told her little about how it would handle other requests.

Structured evaluations, called evals, fit this gap. Running evals on an Agent Skill answers three questions: does it work reliably across varied prompts, does it hold up in edge cases, and does it beat using no skill at all? Evals also give Priya a feedback loop, known as eval-driven iteration, for improving the skill systematically. She begins by writing test cases in `evals/evals.json` inside the skill directory, then runs each one with the skill and without it.